An interior design studio holds client consultations on its own site through an embedded Zoom call. The meetings connect, but high-definition video never turns on, and the owner also wants everyone shown in a grid with background images available. She asks her developer what is missing.

In the Zoom Meeting SDK for Web, SharedArrayBuffer is required for HD video, gallery view and virtual backgrounds, which covers all three of her requests. The `zoom-meeting-sdk-web` skill in the partner-built Zoom plugin gives a direct fix when HD video is not working: enable the SharedArrayBuffer headers. The skill also counts missing SharedArrayBuffer headers among its common failure points when higher-end meeting features are expected. For the setup itself, it sends the developer to its page `concepts/sharedarraybuffer.md`.